Every month, a sales engineer sets a calendar reminder to log in to Claude and fetch the receipt for her Claude Pro plan so she can attach it to an expense report. This month she is working from her mail app and would like to skip that trip.

The receipt is already in her mailbox. For Claude Pro, Max, and Ultra subscriptions purchased on the web, all invoices are automatically emailed to the billing email address. To find one that was sent earlier, she searches her inbox for the subject line "Your receipt from Anthropic."

The messages go to the billing email address, so that is the inbox to search. People who subscribed through Claude for iOS or Claude for Android manage their receipts through their Apple App Store or Google Play account instead.